A market-research tool produces one report from several hundred product reviews. Deciding which themes matter takes judgment, but reading each review and pulling out complaints is repetitive. At present one expensive Claude model does every part, and the reading consumes most of the budget.

This shape of job suits the orchestrator-worker pattern, one of the two common multimodel strategies on Claude Platform. A multimodel strategy pairs a frontier model with a lower-cost one so that most tokens are billed at the lower rate. In this pattern an orchestrator model delegates bulk work to lower-cost worker models.

The developer would make the frontier model the orchestrator and have it hand the review reading to workers. Claude Haiku 5.5 is a candidate for the worker role, since it is suggested for the lowest latency and price, with subagent tasks and high-volume intelligent processing among its example uses.